`pg_dump` makes the pre-upgrade database backup for self-hosted Claude Managed Agents on Kubernetes, and its output is piped into the `age` encryption tool:

```bash
set -o pipefail
PGSSLMODE=require pg_dump -d '<connection-string>' -Fc \
 | age -r "$(cat cma-backup.agepub)" -o cma_server-<old-version>.dump.age
```

Put the number of the release you are leaving in place of `<old-version>`, and your database connection string in place of `<connection-string>`. The file `cma-backup.agepub` is the public backup key in your current directory. Use a `pg_dump` with the same major version as your database server (16 or later), or a restore can fail.